# Quick reference: five events a Managed Agents workflow client handles

Dynamic workflows in Claude Managed Agents (beta) let the agent start *workflow runs* for large, many-part jobs. The client contains no orchestration code for them. It reads one session event stream, opened with `client.beta.sessions.events.stream(session.id)` in both the Python and TypeScript SDKs, and branches on the event's `type`.

| Event type | Fields read | Client action |
|---|---|---|
| `workflow_run.created` | `workflow_run_id` | Add the ID to the set of open runs |
| `workflow_run.status_ended` | `workflow_run_id`, `result.type` | Remove the ID and log the result type |
| `agent.custom_tool_use` | `name`, `input`, `id`, `evaluated_permission` | Run the tool and answer, if the permission is `"allow"` |
| `session.status_idle` | `stop_reason.type` | Exit if it is `"end_turn"` and no run is open |
| `session.status_terminated` | none | Exit unconditionally |

**The open set.** Since the first two events share `workflow_run_id`, a set of strings that begins empty holds exactly the runs that have started and not yet ended. Python declares it as `open_runs: set[str] = set()`, and TypeScript as `new Set<string>()`.

**The tool call fields.** A custom tool is one that the client runs on the agent's behalf. `name` identifies the tool and `input` holds its arguments. The event's `id` goes back as `custom_tool_use_id` in the `user.custom_tool_result` that answers the call. `evaluated_permission` gates execution, and the basic loop acts only on `"allow"`.

**The exits.** Only the last two rows can end the loop. The idle row has two conditions, the `"end_turn"` stop reason and an empty set, and any other idle leaves the client waiting. The terminated row has no condition: the loop ends even if IDs remain in the set.